Fields in `external_user_details`, the object that describes an end customer on a Claude Platform user profile, can be overwritten but never emptied. Once you've sent a value for a field such as `entity_type` or `account_status`, you can replace it with another value later, but you can't clear it. Because of this, omit any value you don't know when you create the user profile, and don't send a placeholder for it.